**Protecting a draft while a Claude Code session moves to the background**

Text typed while Claude Code is waiting to background a session is protected from loss. Since v2.1.219, any typing in the input during that wait called off the move to agent view, Claude Code's research-preview list of background sessions. To continue, the user sends or clears the text and presses `←` once more. The notice displayed at that point reads:

```text
Backgrounding cancelled — you have unsent text in the input. Send it or clear it, then press ← again.
```